Anthropic's March 5, 2026 article "Common workflow patterns for AI agents—and when to use them" reported that three patterns cover the vast majority of use cases in production: sequential, parallel, and evaluator-optimizer. The company said this came from having worked with dozens of teams building AI agents. It also warned that each pattern solves different problems, and that choosing the wrong one costs latency, tokens, or reliability.